Filtering threads by status, configuring multiagent setups and working with workflows in Claude Managed Agents all arrived in the Anthropic CLI (`ant`) on 2026-10-09, with release 1.40.0. Five days later, on 2026-10-14, release 1.41.0 extended the agents themselves with a new field, which is named `execution_identity`.